A workspace ID that doesn't belong to the organization matches no Anthropic telemetry destination, and that holds even for a destination whose `workspaces.type` is `all`. For an ID that does belong to the organization, a destination counts as covering it when the type is `all`, when the workspace appears in the `include` list, or when it is absent from the `exclude` list. Enabled and disabled destinations alike can match. These rules govern the `workspace_ids` argument of `anthropic_telemetry_destinations` in the Anthropic Terraform provider.